**How many rounds of tool calls should I hard-code for a Claude API agent? Two? Five?**

The standard loop isn't built on a fixed count; it follows the `stop_reason` field of each response. Begin with a request that holds your `tools` array and the user message. Then loop, shown here as pseudocode:

```
send request (tools array + user message)
while stop_reason == "tool_use":
    run each requested tool
    send a new request with the tool_result blocks
```

Each new request also includes the original messages and the assistant's response. Any value other than `"tool_use"` ends the loop, for example `"end_turn"`, `"max_tokens"`, `"stop_sequence"` or `"refusal"`. This loop applies to client-executed tools, meaning user-defined tools and Anthropic-schema tools such as `bash`, whose code your application runs.